Omar builds a research tool for a small publisher, and each request to the Claude API carries a very long prompt full of manuscript text. When a request misses the prompt cache, he has no sense of how much of that prompt was affected, so hunting for the cause has meant reading through pages of text on a hunch.

Cache diagnostics, a public beta of the Claude API that Anthropic announced on May 13, 2026, reports how many tokens missed the cache, alongside a `cache_miss_reason` showing whether the model, system prompt, tools, or messages changed from the previous turn. Anthropic says this means finding the cause in a long prompt "isn't guesswork." Omar enables it by passing `diagnostics.previous_message_id` on his Messages request with the `cache-diagnosis-2026-04-07` header.